**`expired`, `reprice_unavailable` and `not_enabled`**

`expired` is a `reason` in the Claude API's `usage.fallback_credit` object, which reports the outcome of a fallback credit (beta) retry. It means that the token's 5 minutes have passed or that a single-use token can't be used, and redemption is no longer possible. `reprice_unavailable` and `not_enabled` mean that the request was served with no credit and that there is nothing to change. Those two can appear in either redemption mode, `strict` or `best_effort`.